Repair requests for a bike-share fleet pass through a Go worker, and the developer wants Claude's answer as a typed value for the dispatch queue. Her request to `anthropic.ModelClaudeOpus5_6` already uses structured outputs with a raw JSON schema, a map defining the string `bike_id` and the boolean `rideable`. The Claude API delivers the matching JSON inside a text content block. In the Claude Go SDK, she loops over `message.Content`, switches on `block.AsAny().(type)`, and handles the `anthropic.TextBlock` case. `json.Unmarshal` then fills a struct whose `json` tags match the schema's property names.

```go
type Repair struct {
	BikeID   string `json:"bike_id"`
	Rideable bool   `json:"rideable"`
}

// message is the result of client.Messages.New(...)
for _, block := range message.Content {
	switch variant := block.AsAny().(type) {
	case anthropic.TextBlock:
		var repair Repair
		json.Unmarshal([]byte(variant.Text), &repair)
		fmt.Printf("%#v\n", repair)
	}
}
```